Every prompt in a podcast app's TypeScript backend ends with "reply only in JSON", and episode metadata still arrives with fields missing now and then. The project already describes episodes with Zod, a schema library.

JSON outputs, part of structured outputs on the Claude API, make the response follow a schema. With the Claude TypeScript SDK, the developer imports `zodOutputFormat` from `@anthropic-ai/sdk/helpers/zod`, wraps the Zod schema in it, and hands the result to `client.messages.parse()` as `output_config.format`.

```typescript
import { z } from "zod";
import { zodOutputFormat } from "@anthropic-ai/sdk/helpers/zod";

const EpisodeSchema = z.object({ title: z.string(), guest: z.string() });

const client = new Anthropic();

const response = await client.messages.parse({
  model: "claude-opus-5-6",
  max_tokens: 1024,
  messages: [{ role: "user", content: "Episode 'Night Trains' features Ana Ruiz." }],
  output_config: { format: zodOutputFormat(EpisodeSchema) }
});
```

The schema travels with the request, so the shape is no longer left to the wording of the prompt.